**Design note: one job for each data source in a Claude investment analysis**

Claude Academy's "Build financial models" use case requires three enabled connections: S&P Global, Daloopa and Box. Together they open the user's financial research stack to Claude. The example prompt, which evaluates a healthcare SaaS company named MediTech Solutions, does not ask for data in general. It tells Claude what to fetch from each connection.

**Daloopa covers the target company.** Claude searches for MediTech Solutions and pulls its historical revenue, EBITDA margins, customer metrics and growth rates. In the example, Claude used this history to verify the stated $50M annual recurring revenue (ARR), 35% growth rate and 18% EBITDA margin.

**S&P Global covers the public peers.** Claude finds public companies in the sector and collects their current trading multiples, growth rates and margin profiles. The prompt also states the purpose, which is to validate a 7.0x exit assumption.

**Box covers the format.** Claude searches the "IC Templates" folder for the firm's investment committee (IC) template and uses its private equity model format as the structure of the workbook.

Public trading multiples leave one question open: what did recent exits actually achieve? Claude's Research feature addresses it by finding current transaction data across multiple sources. A run takes a few minutes and ends in a thorough report with verified citations, and enabled financial data connectors let Claude cross-reference internal knowledge with external market data. A suitable request reads:

```text
Find healthcare SaaS exit transactions in the last 18 months for companies
in the $50-100M ARR range. What multiples did they actually achieve?
```